A platform engineer has been asked to package his company's internal Claude Code workflows so that other teams can install them. He needs to write several kinds of components and would like help made for that job.

The official Claude Code plugin for this is plugin-dev. A plugin is an installable collection of skills, commands, agents and hooks, and plugin-dev is meant for building such plugins. It provides skills for creating skills, hooks, commands and agents, the same four kinds of parts that make up a plugin.

The claude-automation-recommender skill, in the claude-code-setup plugin of anthropics/claude-plugins-official, maps codebase signals to plugins. For the signal "Building plugins", it recommends plugin-dev. The recommender is read-only, so he installs the plugin himself:

```bash
/plugin install plugin-dev
```